**Briefing: Aiwyn Tax in the Claude marketplace**

*What it is.* Aiwyn Tax is a plugin listed in the Claude marketplace. It was formerly called Column Tax, and its listing carries both names in the title "Aiwyn Tax (formerly Column Tax)". Someone who knew the plugin under the Column Tax name will now find it under the Aiwyn name.

*What it does.* The plugin estimates a user's taxes at two levels, federal and state. The estimate comes from Aiwyn's tax engine. The listing's one-line summary reads: "Estimate your federal & state taxes with Aiwyn's tax engine".

*What goes in and what comes out.* A user hands Claude their tax documents and receives a 1040 PDF in return. W-2s are the example of a tax document that the listing names; they are given as an example and not as the only kind of document.

*The claim about the engine.* According to the listing, Aiwyn's tax engine has filed over 1 million returns. Two details of that statement matter when repeating it. The figure is "over 1 million", so it is a lower bound and not an exact count. It also describes the tax engine, and it is not a count of people who have used the plugin with Claude. The stated job of the plugin itself is to estimate taxes and return a 1040 PDF.